**Connectors and plugins that come from the tenant in Claude for Government**

An organization owner in Claude for Government may open the organization's Config page in the admin portal and find a connector or plugin that nobody in the organization added. Such an item was set up by the tenant, and the organization-level page offers no way to modify it. To make their origin clear, these tenant-added connectors and plugins are shown with the label **Inherited from your tenant**.